# Memory, history and deletion in Claude Tag

Claude Tag is Claude's integration with Slack, offered in beta on Team and Enterprise plans. Two kinds of stored information come up when people ask what it keeps: Claude's memory and the conversations themselves. They follow different rules.

**Memory** is the context that Claude Tag remembers in order to do its work. It is held per channel and per workspace. Finishing a task doesn't clear it, because channel and workspace memory is retained instead of being thrown away after each job. Both memory and activity respect channel boundaries. What Claude remembers stays under human control: admins can review or delete it, and Owners can view, edit and delete it.

**Conversation history** is kept separately by each platform. A thread or direct message begun in Slack will not be listed in your Claude chat history at claude.ai/recents. A chat begun in the Claude web app is likewise not accessible from Slack. Someone who discussed a plan with Claude on the web in the morning therefore can't open that chat from Slack in the afternoon.

**Deletion** depends on which side holds the data. On Claude's side, disconnecting the integration or uninstalling the app causes conversations to be deleted automatically within 30 days. On Slack's side, the conversations are subject to your organization's Slack retention policies. To know how long a conversation remains in Slack after an uninstall, check those policies, since the 30-day period describes deletion from Claude.